**Exercise with answers: mark up a generation module for `anthropic` Python SDK 1.x**

Below are six fragments from a project on `anthropic` 0.x. `Invoice` is the project's own model class. For each fragment, decide whether the upgrade to 1.x concerns it.

```text
A  client.completions.create(..., max_tokens_to_sample=300)
B  prompt = f"{HUMAN_PROMPT} Summarize this{AI_PROMPT}"
C  defaults = {"top_p": 0.9}      # unpacked into an Anthropic SDK call
D  client.messages.parse(..., output_format=Invoice)
E  client.messages.parse(..., stream=True)
F  if isinstance(result, Stream):  # result is a message stream
```

**Answers**

**A and B: yes.** The Text Completions API was removed in 1.x. Its markers are `completions.create`, `HUMAN_PROMPT`, `AI_PROMPT` and `max_tokens_to_sample`, and all four appear here.

**C: yes.** The sampling parameters `temperature`, `top_p` and `top_k` were also removed. This line is easy to miss, because a search for `top_p=` finds keyword arguments only and the parameter here is a quoted dict key. It counts because the dict feeds an SDK call. A `temperature` variable holding a thermostat reading would be left untouched.

**D: no.** Handing a model class to the SDK's helpers as `output_format=Model` is unchanged between 0.x and 1.x. The `output_format` matches that matter are raw dicts, written `output_format={...}`.

**E: yes.** Any `.parse(` call that passes `stream=` goes on the inventory as a possible `messages.parse(stream=...)`.

**F: yes.** An `isinstance(` check against `Stream` or `AsyncStream` is inventoried when it is aimed at a message stream.